Priya Raman manages desktop software for a logistics company whose infrastructure already sits with large cloud vendors. A colleague asked her whether the company's Claude Desktop setup could send model requests through something on AWS or Google Cloud that hadn't been on the list before.

It can. On December 10, 2026, Anthropic's changelog announced two new inference providers for Claude Desktop: Claude Platform on AWS and Claude Models on Google Cloud (Anthropic managed). An inference provider is the service that Claude Desktop's model requests go through. The announcement applies to organizations that run Claude Desktop on third-party (3P), the mode in which inference goes through a provider the organization configures. Priya's company runs Claude Desktop that way, so either new provider is open to it, selected through the `inferenceProvider` setting, once its installs are on version 19.9903.0 or later.